In the finance office, Kenji sees one line for the engineering team's AI coding assistant and asks what drives it and how it relates to work delivered.

A breakdown that answers both questions appears under "Cost Analysis" in the sample Claude Code Productivity Report, part of Anthropic's `claude-code-monitoring-guide` repository. Spending is split by token type, with a dollar cost beside each: total input tokens of 3,245,670 ($32.46) and total output tokens of 2,156,780 ($70.99). The report then gives the total cost for the week, $103.45, and a cost per issue, listed as $2.46. A pie chart of token usage distribution accompanies the list. In this example the output tokens are fewer but account for more of the cost. The amounts are sample data, so Kenji should ask engineering for a report in the same shape from their own telemetry.